Four phases make up an example schedule for taking code modernization from a first pilot to an enterprise-wide effort: weeks 1-2, weeks 3-4, weeks 5-8 and month 3+. Working in stages like these is meant to keep risk low while teams gain expertise and confidence. The timeline is offered as an example of a pattern described as typically predictable enough to plan around, and it appears in Chapter 07 of Anthropic's Code Modernization Playbook.